Kwame, an accountant, has just moved his saved context from another AI assistant into Claude. He is thinking of writing quiz questions about his clients and habits to test whether anything carried over.

Claude's memory import flow offers a quicker check. Once the import is complete, he can click the "See what Claude learned about you" button, which starts a new conversation using this prompt:

```
I updated my memory. What did you learn about me?
```

The button exists in both the new and the legacy memory experience, but timing differs: updated memory shows shortly after the import in the new experience, and within 24 hours in the legacy one. Kwame may notice gaps, because imports are experimental and Claude's memory focuses on work-related topics, so unrelated personal details may not be retained.